A freelance designer named Bram wrote a small Claude Code skill for his Mac months ago. After he updates, with computer use turned on, the skill no longer loads and a notice appears at launch. He hasn't edited the file, so he suspects the name he gave it:

```
computer-use
```

He is right. Claude Code 2.1.332 made `computer-use` a reserved skill name on Macs with computer use on. A user's own skill of that name stops loading, and so does a user's own command of that name. The start-up notice that Bram saw says to rename it.

The fix is to give his skill a different name. The reservation applies where both conditions hold: the machine is a Mac, and computer use is on.